**Q: I finally got Claude Cowork to produce a findings doc exactly how I like it. Can I save that setup as a command I can reuse?**

Yes, by turning the task into a skill of your own. Start by telling Claude your rules for the work, such as the taxonomy you use and how you format quotes. Then, in the same task, send:

```
Make what we've done in this task so far into a skill called /interview-findings.
```

Read through the resulting skill, and save it if Claude hasn't saved it already. This takes a few minutes of conversation, and from then on `/interview-findings` runs with your standards.